`generate-changelog.yml` is where Claude writes the changelog for the anthropics/claude-agent-sdk-python repository. The job has none of the publishing credentials (PyPI upload rights and the deploy key) and runs after the upload to PyPI. The `release` job takes only `CHANGELOG.md` from it. Both jobs refuse that file unless it is a plain text file with no credential-like strings in it, and the repository's CLAUDE.md says to keep it that way.